The Entity Management module, Part 2E of the cold-start-interview skill in Anthropic's corporate-legal plugin, takes 2–3 minutes when it is active. It opens by asking the user to upload an org chart or entity list, even a rough one or a spreadsheet, since reading a document is faster and more accurate than answering from memory. Claude extracts entity names and types, each entity's jurisdiction of formation, the ownership chain and percentages, and any entities flagged as dormant or inactive. The results go to `## Entity Management` in the config.